**We keep answering the same question over and over. Does Anthropic's Customer Support plugin help turn a solved ticket into documentation?**

It does, through the `/kb-article` command, which drafts a knowledge base (KB) article from a resolved issue. The stated aim is to reduce future ticket volume.

The illustrative example in the plugin's README starts from a repeat problem:

```
/kb-article How to configure webhook notifications —
just resolved this for the third customer this month
```

Claude then produces a structured how-to article containing prerequisites, step-by-step instructions, verification steps and common issues, optimized for search.